**Exercise: your monitor crashed during a Claude Managed Agents session (beta)**

*Situation.* A monitoring process follows a session whose agent uses dynamic workflow runs, jobs that run on threads inside the session. The process restarts with empty memory. The last session status event in the history is `session.status_idle` with `retries_exhausted`.

*Tasks.* (a) Find the open runs. (b) Find which of them are idle. (c) Decide whether the job succeeded. (d) Choose the next action.

*Solutions.*

(a) There is no endpoint for listing runs. List the session's events with `types[]` set to `workflow_run.created` and `workflow_run.status_ended`. A run that was created and has no end event is open.

(b) Add `workflow_run.status_running` and `workflow_run.status_idle` to `types[]` and take the newest status event of each open run; a run may not have one yet. Two cautions apply: a running status doesn't show that a thread is busy, and a run that an interrupt paused might still be reported as running.

(c) Success can't be inferred. `retries_exhausted` says that the agent gave up on an error. When a run ends, the agent receives an ending notice, and this idle may precede or follow the reading of it without revealing the order. It never marks the work as done.

(d) Observe the session. A return to `running` that you didn't trigger is the agent's turn on a notice, so wait for the following idle. Without such a return, handle it as a failed agent turn in one of two ways: send a `user.message` to let the agent go on, or take each run's result from its `workflow_run.status_ended`.